**I know the `compaction` parameter is rejected alongside `thread`. Can I get around that by sending a compaction block instead?**

No, that route is closed too. Compaction on demand is not available with message threads, the Messages API beta enabled by the `message-threads-2026-08-12` header. A request that carries `thread` returns a 400 in either of two cases: it sets the `compaction` parameter, or it sends a `compaction` block with the `compact-2026-09-04` beta header. To shorten a threaded conversation, write a summary in your own code and start a new thread from it. Send the summary as an ordinary message in a request with `"thread": {"type": "create"}`, and include `system` and `tools`.